**Telling employees apart from background jobs**

An internal sales research tool runs on a self-hosted Claude Managed Agents server. Salespeople start sessions after signing in with single sign-on, and a nightly job starts others with the server API key. The developer wants the model gateway's usage report to show which salesperson made each call, and has been planning a lookup table keyed by session ID.

The `oauth_exchange` credential supplier already passes this information along. When the server calls the assertion callback, the HTTP service you build to return a signed statement, the request includes `principal`: the caller that created the session.

For a single sign-on caller, `issuer` holds that caller's `issuer_url`, and `subject` holds the caller's subject. For the server API key, the value is:

```json
{"issuer": "cma", "subject": "server"}
```

The callback can check for that pair to recognize the nightly job and use `subject` to name the person in other cases.